A client already written for Claude Managed Agents sessions in which the agent waits for every tool result may not answer calls the way async tools require. Async tools are the session feature that lets an agent continue while calls are open, and they alter the client's job of answering those calls. Keep the feature off for such a client until its code has been updated. Extra runtime and extra token cost are also possible once it is on.